**Size limits on user profile metadata in the Claude API?**

*How many keys, and how long can they be?*

The `metadata` parameter of the Claude API's beta Update User Profile endpoint (`POST /v1/user_profiles/{user_profile_id}`) has three limits: a maximum of 16 keys, keys of up to 64 characters, and values of up to 512 characters. The values are strings.

Keep in mind how updates treat this map. The pairs you send are merged into the profile's stored metadata, so a key you provide overwrites its existing value and a key you don't mention stays in place. If there is a key you no longer need, remove it by sending it with an empty string as its value.